Inheriting a colleague's service is how a developer at a car-sharing company meets a one-line startup command, `ant beta:worker poll`, with no tuning flags at all. Before editing the runbook for the damage-report agent, she wants to know what that bare command actually does.

It starts the `ant` CLI worker for a self-hosted Claude Managed Agents environment (beta, header `managed-agents-2026-04-01`), and these defaults apply:

| Flag | Default | Controls |
| --- | --- | --- |
| `--workdir` | `.` | Where skills are downloaded and tools read and write files |
| `--max-idle` | `60s` | How long the worker waits on an idle session |
| `--max-concurrent-calls` | `1` | How many of a session's tool calls run at once |
| `--log-format` | `text` | Log output format |

So the service works in the current directory, runs calls one at a time and logs plain text. The company feeds logs into structured ingestion, which calls for one change:

```bash
ant beta:worker poll --log-format json
```